**The `traces/` directory is not a train-only folder**

`traces/` receives a trace for every case the eval runner executes, held-out test cases included. When hill-climbing a Claude-powered app, it must therefore not be handed whole to the analyzer, the subagent that proposes changes. Give the analyzer the previous round's exact paths in this form:

```
vN/traces/<id>_rep<k>.json
```

Include a path only when its `<id>` is in `_state.json.train_ids`. Copying those files to a scratch directory also works. Tell the analyzer to read nothing else under `traces/`.